Harassment, PII and spam in comments and reviews are moderated using the data in `data/ugc/`. Counterfeits, medical claims, off-platform payment and seller-tier rules in marketplace listings belong to `data/product_listings/`. The main worked example, ad creatives, lives in `data/ad_creatives/`. Every company and brand in these samples is fictional and Pillow generates the creative images, which is why the ground-truth labels are described as correct by construction. These three directories hold the domains handled end to end by Anthropic's cookbook "Content policy enforcement with Claude".